Halfway through review, a teammate points out that Tomás's merge request calls the same weather service on every page load. Tomás, a junior developer, agrees that the responses should be kept for reuse but isn't sure how to structure it, and the senior engineers are busy.

He can ask inside the merge request (MR) itself with Claude Code GitLab CI/CD, the beta integration that GitLab maintains for running Claude Code in pipeline jobs. In the MR discussion he writes:

```text
@claude suggest a concrete approach to cache the results of this API call
```

The result is more than advice: Claude proposes changes, adds code with appropriate caching, and updates the MR. This assumes that his team has enabled the optional mention-driven triggers, where a webhook for "Comments (notes)" feeds a listener that starts the pipeline whenever a comment contains `@claude`.